Claude Sonnet 5's default visual style is a consistent look that the model might settle into when a frontend or design brief is open-ended. It can suit some briefs yet fit poorly for dashboards, dev tools, fintech, healthcare, or enterprise apps. Generic corrections are a weak fix: telling Claude Sonnet 5 "don't use that color" or "make it clean and minimal" tends to move it to another fixed palette instead of producing variety.